**Our developers route Claude Code through an internal LLM gateway. We applied the HIPAA configuration on Claude Enterprise, so is that traffic safe for PHI?**

No. Members of a Claude Enterprise organization with the HIPAA configuration applied can still run Claude Code through an LLM gateway or a custom base URL, but those sessions don't receive the configuration. Anthropic's Business Associate Agreement (BAA) doesn't cover them, so protected health information (PHI) has to stay out. The HIPAA configuration is the organization setting that brings Claude Code (local mode) and Cowork (local mode) under the BAA. For terminal sessions, coverage applies when members sign in with their Claude Enterprise account and Claude Code connects directly to Anthropic, with no gateway or cloud provider in between.